**Two quick ones, since my team is adding Claude to a .NET app and a Rust service: what form does the C# SDK come in, and where are the Rust method signatures written down?**

The Anthropic C# SDK comes as a NuGet package, and its repository is `https://github.com/anthropics/anthropic-sdk-csharp`.

For Rust, open `api.md` in the Anthropic Rust SDK repository at `https://github.com/anthropics/anthropic-sdk-rust`. That file holds the SDK's method signatures.

Both SDKs include beta support for Claude Managed Agents, and both name the related types with the `BetaManagedAgents*` prefix. In Rust, the path to Managed Agents agents is `client.beta().agents()`.